Offboarding automation for Claude Enterprise can recover a purchased seat whenever an employee leaves, since removing the member sends the seat they occupied back into the organization's pool. Before building on this, check two conditions. If an identity provider controls membership through SCIM, the Claude Admin API answers removals with 400. If the departing person is an `owner`, `membership_admin` or `primary_owner`, their administrative role puts them out of this API's reach. In other cases, a key scoped with `write:members` performs the removal by calling `DELETE /v1/organizations/users/{user_id}`.